Preparing a talk for a bar association lunch, a law professor wants to name the specific tasks that one in-house team handed to an AI system, and how long it took. Anthropic's December 2025 article on its legal team gives four workflows built with Claude. The first is marketing review, and the second is contract redlining. The third is outside business activity review, which checks employees' outside roles for conflicts of interest. The fourth is privacy impact assessments. These did not appear at once: over several months and lots of experimentation, some of the team's biggest pain points evolved into repeatable workflows. The professor should say "some," since Anthropic does not claim every pain point on the team's list was solved.